# Zoom Scopes Across the Life of a Meeting

This timeline orders some Zoom API endpoints by the stage of a meeting they relate to. The scope strings are those in the granular OAuth scopes reference of the Zoom plugin, a partner-built Claude plugin in Anthropic's knowledge-work-plugins repository. Each scope is given in its unsuffixed form, and all of them are also listed with an `:admin` suffix. A `:master` suffix exists only where noted.

**Looking ahead.** An app lists upcoming meetings with `meeting:read:list_upcoming_meetings`. Getting a meeting SIP URI with passcode uses `meeting:write:sip_dialing`, a `write` scope even though the endpoint name begins with "Get". Neither has a `:master` form.

**Obtaining tokens.** Getting a meeting's token takes `meeting:read:token`, which does have a `:master` variant. The join token for local recording takes `meeting:read:local_recording_token`, which does not.

**In the meeting.** In-meeting controls are covered by `meeting:update:in_meeting_controls`, listed with `:master` as well. A meeting app is added with `meeting:write:open_app` and deleted with `meeting:delete:open_app`. A participant's Real-Time Media Streams (RTMS) app status is updated with `meeting:update:participant_rtms_app_status`. These last three scopes stop at `:admin`.

**After it ends.** Four scopes read past meetings. Details come through `meeting:read:past_meeting`, participants through `meeting:read:list_past_participants`, Q&A through `meeting:read:past_qa`, and past instances through `meeting:read:list_past_instances`. Of these four, the instances scope alone is listed with `:master`.